Identity and access, data governance, audit logging, and admin policy are the four control families that Anthropic identifies as the ones that matter in Claude Enterprise. A security team that wants to learn what's new in them, or how its existing security tools can plug in, will find both topics on the agenda of Anthropic's on-demand webinar "Enterprise Readiness: A CISO's Guide to Deploying Claude."